**On call tonight, and our AWS worker's identity token is being refused by the Claude API. I only see "Authentication failed". Is the cause recorded anywhere?**

It is, in the Claude Console. A rejected Workload Identity Federation exchange returns an opaque `401` `authentication_error` with the message `Authentication failed`, so the response itself won't explain the refusal. Open the authentication history page at `platform.claude.com/keys/workload-identity?tab=history` to find the deny reason. Two causes are worth having in mind. For STS web identity tokens, the most common AWS-side one is an `iss` that doesn't exactly match the registered `issuer_url`. For EKS projected tokens, the most common is an `aud` that doesn't match the rule; the token should carry `https://api.anthropic.com`.